# Denying a Claude Code skill under all of its names

A skill in Claude Code can be known by more than one name, for example an alias or a display name, and Claude might call it by any of them. To block the skill regardless of which name Claude uses, one `deny` rule is enough if it is written in the parameter form. For a skill named `deploy`, that rule is `Skill(skill:deploy)`.